**Integrating batches and labeling cell types with Claude**

Suppose a researcher has single-cell data from a multi-batch experiment and needs to integrate the batches and also annotate cell types. The first task calls for scVI or scArches, while the second calls for SCANVI or CellAssign. Guidance for all four methods is available to Claude through one skill, usable in Claude Code and Claude.ai: the scVI-Tools skill bundle.